**Does each Managed Agents script get its own shell?**

*Chatty question, sorry! I have async tools on in Claude Managed Agents (beta), and my `bash` calls from separate scripts seem to take turns. Don't they have separate shells?*

In a cloud environment they don't. A thread has a shell that all of its scripts share, so the server can hold a `bash` call until the one in progress finishes, whichever script issued it. A call that is pending your confirmation doesn't occupy the shell, which means calls made after it can execute ahead of it.

A self-hosted sandbox works differently. Multiple `bash` calls can be open together there, and your worker decides which shell handles each of them.